# Handover memo: the nightly key inventory job

**To:** Anjali, incoming platform owner
**From:** Henrik

Friday is my last day, so here is what you need for the job that audits API keys in our Claude Console organization through the Claude Admin API.

**Get the admin role first.** Your current organization role is `developer`, which lets you use the playground and manage API keys. That isn't enough to get your own admin credential. Both creating a Console Admin API key (the kind that starts with `sk-ant-admin...`) and signing in with the `org:admin` scope require the `admin` role.

**What the job does.** It reads our existing keys, renames those that break our naming convention, and changes the status of those a team has retired. That list is also the full set of things the Admin API can do to a key.

**The request you'll keep getting.** Teams ask whether the job can issue a replacement when it retires a key. It can't, because the Admin API has no ability to create API keys. Send people to the Claude Console, and the job will see the new key on its next run.

**Keys with my name on them.** I created the service account key that the reporting pipeline uses. A service account is a non-human identity, and its keys depend on it, not on whoever created them. Removing me from the organization leaves that key working. Archiving the service account would stop it, so don't archive the account while tidying up after me. Managing service accounts through the Admin API takes an `org:admin` access token; an Admin API key isn't accepted on those endpoints.